**Q: Every other skill in Claude for Manufacturing seems to stop and ask before doing anything. Why doesn't the morning report do that?**

The morning-plant-pulse skill in Anthropic's Claude for Manufacturing plugin has no approval gates, and that is by design. An approval gate is a pause for a person's say-so before a change. This chain of skills is read-only and writes to no system of record, so it has nothing to pause for, and that is the whole reason it can be scheduled. Any step that would need a gate does not belong in the chain. The reschedule proposals it produces show the rule in practice: they are drafted for the plant's scheduler to consider and are never applied.